A finance director is building a business case for an AI deployment and the budget committee wants to know how soon a comparable firm saw a measurable return.

One reported figure comes from Norwegian Bank Investment Management (NBIM), which manages Norway's sovereign wealth fund and deployed Claude across its organization with Anthropic and AWS. NBIM had set a goal of 20% efficiency gains across all operations. According to Anthropic's financial services guide to building autonomous AI agents, its AI transformation delivered measurable results within the first year, including a 20% efficiency improvement achieved by June. The director can cite the target and the reported outcome side by side, while making clear to the committee that the figure is the guide's account of one organization's results with its 700-person workforce.